`options.abortController` is honored earlier since version 0.3.349 of the Claude Agent SDK for TypeScript. If it is already aborted, `query()` starts no Claude Code process and the query fails with the usual `AbortError`. The release also changed sessions that the SDK refuses, as when Claude Code is too old: such a session stops its process at once on macOS and Linux and aborts `SpawnOptions.signal`.